A briefing pack ahead of every client meeting is the stated purpose of one plugin in the Claude marketplace on claude.com. The plugin bundles five components. Performance reports come from client-report, preparation for review meetings from client-review, proposals for prospective clients from investment-proposal, PowerPoint files from pptx-author, and the briefing pack from meeting-prep-agent. The marketplace lists this plugin under the name Meeting Prep Agent.